**Got `stop_reason="pause_turn"` with web search and code execution. Error? Do I resend something?**

It's a checkpoint, not an error. With server-side tools in the Claude Messages API, such as `web_search`, `web_fetch` and `code_execution`, a single call can run many tool iterations internally and then return `pause_turn`. Append the response content as an assistant turn and call again, repeating until `stop_reason` is `"end_turn"`.

This Python sketch is condensed from the Claude Cookbook's agentic search loop, where `request["messages"]` is the `messages` list:

```python
for turn in range(max_turns):
    with client.beta.messages.stream(**request) as stream:
        response = stream.get_final_message()
    messages.append(
        {
            "role": "assistant",
            "content": [b.model_dump(exclude_none=True) for b in response.content],
        }
    )
    if response.stop_reason == "end_turn":
        break
```

The full loop also continues on `max_tokens` and raises an error for any other stop reason.